A site reliability engineer works in a narrow split terminal, 90 columns wide. In Claude Code's fullscreen layout he types `/diff` and gets only a line asking for a wider terminal, because under that layout the `diff` mod opens nothing below 110 columns.

He can widen the window, or run without the fullscreen layout:

```
CLAUDE_CODE_NO_FLICKER=0
```

Without that layout, `/diff` opens inline at any width as a dialog. It shows five file rows at a time around the selected one, marked `❯`. Enter shows that file's hunks, its blocks of changed lines, alone. Escape backs out to the list, and a further Escape closes the dialog, leaving `Diff dialog dismissed` in the transcript.